**I remember writing-type tasks coming second in Anthropic's Claude Cowork data, and a long way behind first place. Do I have that right?**

Yes. In Anthropic's May 2026 sample of Claude Cowork sessions, content creation and copywriting ranked second at 16.4%, less than half the 33.4% held by business process and operations. The category covered synthesis-intensive business communications: drafts, slide decks, posts and proposals. Anthropic observed that a blank page is often the first barrier to getting started, and called Cowork a useful tool for threading thoughts and information into a rough draft. It also said these tasks cross roles, naming marketing, communications, business development and project management among those likely to use Cowork for them.